**Worked example: two jobs for a Zoom App's Express backend**

A Zoom App's frontend runs in the Zoom client's embedded browser and calls its server with plain requests like `fetch('/api/data')`. In the Zoom plugin from Anthropic's knowledge-work-plugins repository, that server is drawn as Express/Node.js and owns OAuth token exchange, REST API calls, business logic and token storage. Two moments show it at work.

**A user has just installed the app.** The backend holds a fresh access token and needs a deeplink, the URL that opens the app in Zoom. The plugin's sample makes a POST to `https://api.zoom.us/v2/zoomapp/deeplink`. The headers are `Authorization` with `Bearer` and the token, and `Content-Type: application/json`. The body is `{ action: '' }` as JSON. The server pulls `deeplink` out of the JSON response, a value like `zoommtg://zoom.us/...` or similar, and finishes with `res.redirect(deeplink)`.

**Zoom loads the frontend.** The request includes the encrypted `X-Zoom-App-Context` header, which this middleware handles:

```javascript
app.use((req, res, next) => {
  const contextHeader = req.headers['x-zoom-app-context'];
  if (contextHeader) {
    req.zoomContext = decryptContext(contextHeader, process.env.ZOOM_APP_CLIENT_SECRET);
  }
  next();
});
```

The helper `decryptContext(header, clientSecret)` turns the base64 header into bytes and cuts it in three: 12 bytes of IV (initialization vector) at the front, 16 bytes of auth tag at the back, and ciphertext between them. Its key is the SHA-256 digest of the client secret. It builds a decipher with `crypto.createDecipheriv('aes-256-gcm', key, iv)`, supplies the tag through `setAuthTag`, and returns the plaintext parsed as JSON. A request without the header passes on with `req.zoomContext` unset.